**Adding a stop button for a running batch**

*So our admin panel kicks off big Claude message batches from a Go backend, and ops keeps asking for a way to halt one that was started with the wrong prompt. What does the handler call, and what should I show them afterward?*

Have it call `Cancel` on `client.Messages.Batches`, check the error, and then read the status from the returned value:

```go
canceled, err := client.Messages.Batches.Cancel(ctx, batch.ID, anthropic.MessageBatchCancelParams{})
if err != nil {
    log.Fatal(err)
}
fmt.Println(canceled.ProcessingStatus) // "canceling"
```

The printed `ProcessingStatus` is `"canceling"`, so that is the word to surface in the panel right after the click. In a web handler, swap `log.Fatal` for your own error response.